`adspirer-analytics-conversion-tracking` is a skill included in Adspirer Marketing Analytics, a read-only Claude marketplace plugin by Adspirer. It audits and grades conversion tracking across Google, Meta, LinkedIn and other channels, plus GA4 (Google Analytics 4), Tag Manager and the Meta Pixel. It is meant to be used, among other cases, when a user asks whether tracking is set up correctly.